# Troubleshooting: 400 with `workflow_run_open` in Claude Managed Agents

**Symptom:** A request returns 400 and `error.details.error_code` is `"workflow_run_open"`.

**Background:** In Claude Managed Agents (beta, header `managed-agents-2026-04-01`), a workflow run executes an agent-written program across many session threads. A run counts as open until it ends, and pausing does not close it. The fix depends on the request that failed.

**Updating the session's `agent`.** This update is refused while any run is open, paused runs included. Bundling other fields does not get them through: a request carrying both `agent` and `budget` is rejected in full. Wait for `workflow_run.status_ended` from every run, or ask the agent to stop its runs. The underlying agent can still be updated, but the session holds on to its own copy.

**Archiving one of the run's threads.** The request fails while the run is open, whether running or idle, unless the server has already archived that thread. Remove the call, since the server archives a run's threads without your help.

**Archiving or deleting the session.** The outcome here is not fixed. With a run open, the request might return 400 in any session status, possibly with this error code, or it might go through. Get the runs ended, by asking the agent to stop them or by waiting, and retry when the session is `idle`.

**Related symptom: the request succeeded, but no ending event arrived.** A successful archive ends every open run with `{"type": "stopped"}`. The stream does not carry the run's `workflow_run.status_ended`, or the `workflow_run.phase_ended` of a phase (a stage of the run) that was still open. Listing the session's events returns them. A successful delete is different, because no `workflow_run` event reports the end of the session's runs.